**Q: Reviewing a teammate's PR: the "no file edits" restriction for our Claude agent exists only as an appended system message. Approve?**

Ask for a code-level check first. On Claude models that accept system messages, a `role: "system"` message is treated as an instruction from the operator, but it carries no guarantee that Claude will follow it.

Limits such as read-only mode should be enforced in the code that runs your tools. In this PR, that means the tool executor itself refuses to perform an edit while the restriction is active, whatever tool call Claude makes through the Claude API. The system message can still tell Claude about the mode change, while the executor is what applies the limit.